Once a Claude message batch has ended, a Go program reads its results one at a time from a stream. The end of the loop alone doesn't prove success, so `stream.Err()` is inspected afterward, and a deferred `stream.Close()` closes the stream. The Anthropic Go SDK opens this stream for the Message Batches API with `client.Messages.Batches.ResultsStreaming`.

```go
stream := client.Messages.Batches.ResultsStreaming(ctx, batch.ID, anthropic.MessageBatchResultsParams{})
defer stream.Close()
count := 0
for stream.Next() {
    result := stream.Current()
    fmt.Println("result for", result.CustomID)
    count++
}
if err := stream.Err(); err != nil {
    log.Fatal(err)
}
fmt.Println("results read:", count)
```